**From requirements to arguments: a Claude Managed Agents job in Ruby**

A product brief asks for an agent that reads a CSV of release data, consults GitHub through an MCP server and produces files. Each requirement maps to a specific argument in the Ruby SDK's beta Managed Agents calls.

*"The job does not need the web."* This belongs to the agent. In the `tools` array of `client.beta.agents.create`, the built-in toolset entry disables both web tools, and it can carry the default permission policy too:

```ruby
builtin = {
  type: "agent_toolset_20260401",
  default_config: {permission_policy: {type: "auto"}},
  configs: [{name: "web_fetch", enabled: false}, {name: "web_search", enabled: false}]
}
```

*"Each run states which agent version it uses."* The session's `agent:` argument takes a hash with `type`, `id` and `version`.

*"The CSV is at /data.csv when the run begins."* A file resource in `resources:` mounts an uploaded file. It needs `type: "file"`, the upload's ID as `file_id` and the `mount_path`.

With the MCP-enabled `agent`, the `environment`, the credential-holding `vault` and the uploaded `file` already created, those two requirements meet in one call:

```ruby
session = client.beta.sessions.create(
  agent: {type: "agent", id: agent.id, version: agent.version},
  environment_id: environment.id,
  async_tools: {type: "enabled"},
  vault_ids: [vault.id],
  resources: [{type: "file", file_id: file.id, mount_path: "/data.csv"}]
)
```

*"We can see which files belong to this run."* Scope the file listing to the session and include the beta value:

```ruby
files = client.beta.files.list(scope_id: session.id, betas: ["managed-agents-2026-04-01"])
files.data.each { |f| puts f.id }
```

The session ID has the form `"sesn_abc123"`, and the file entries are found under `.data`.